**Which lever tends to matter most, according to the value-creation-plan skill, and when should work on it begin?**

According to the `value-creation-plan` skill in Anthropic's anthropics/financial-services repository, add-on M&A is often the largest value creation lever in private equity. Add-ons are bolt-on acquisitions that bring a portfolio company more revenue and capabilities. The skill says "often", so the claim is not made for every deal. Because of that potential size, its notes advise starting the acquisition pipeline on Day 1. The skill's 100-day plan separately lists "Begin add-on M&A pipeline development" under Days 31-60, and its EBITDA bridge template gives add-on M&A its own row.